A town clerk's assistant transcribes long council-meeting recordings. Its stop handler always appends a closing result to the history, even when the previous result for that job is the last thing there and Claude hasn't responded to it.

With async tools on the Claude Messages API, a slow call collects several `tool_result` blocks over time, and one with `status: "running"` plus new output is a progress update. To end a call early, the application writes a `failed` result, and where it goes depends on `messages`:

- If a response from Claude follows the call's last result, add the `failed` result.
- If no response follows it, replace that last result instead of adding a second one.

Replacement has a catch. Suppose the last result was an update carrying the transcript of minutes 20 to 40. That output has to be copied into the `failed` result's `content`, or it is lost.